# Case study: counting agents after a repository tidy-up

A team manages Claude API resources with `ant apply` (`ant` CLI 1.30.0 or later). Its lockfile, `claude-lock.json`, tracks two agent files and one skill. A third agent, a triage agent, was built by hand in the Claude Console. The workspace therefore holds three agents.

One commit makes three changes:

1. `agents/summarizer.md` is renamed to `agents/digest.md`.
2. The unused skill directory `skills/pr-summary` is deleted.
3. A new `agents/triage.md` describes the Console agent.

The team runs `ant apply .` and approves the plan. The workspace now has five agents, and the skill still exists.

**The rename** added one. To `ant apply`, a new file name declares a new resource, and the summarizer agent created from the old name stays in place.

**The deletion** removed nothing. A resource whose file has gone remains on the API, and the command only warns about it.

**The triage file** added another. `ant apply` can't adopt a resource made in the Console or with `ant beta:agents create`. It manages what the lockfile records, so a file describing an existing agent creates a second one.

A run with `--prune` deals with the first two leftovers:

```bash
ant apply --prune
```

The old summarizer agent is archived, and the skill is deleted, because pruning deletes skills and archives the other kinds. The original triage agent is outside the lockfile and is not managed by the command.

The duplicate triage agent was avoidable. Downloading the agent from the Console with **Export as code** gives files that come with their own `claude-lock.json`, and applying that download updates the Console-built resources.